A school's admin tool asks Claude to handle Word handouts. Some requests are for a new handout and others change an existing one. With a single list of steps, the two procedures blur together.

The conditional workflow pattern for Agent Skills guides Claude through such decision points. In `SKILL.md`, the instruction file that Claude reads when the Skill is relevant, the first step determines the task type and routes to a named workflow:

```markdown
## Document modification workflow

1. Determine the modification type:

   **Creating new content?** → Follow "Creation workflow" below
   **Editing existing content?** → Follow "Editing workflow" below

2. Creation workflow:
   - Use docx-js library
   - Build document from scratch
   - Export to .docx format

3. Editing workflow:
   - Unpack existing document
   - Modify XML directly
   - Validate after each change
   - Repack when complete
```

A new handout is built with docx-js and exported. An existing one is unpacked, edited as XML, validated after each change and repacked.